Nadia, a legal assistant at a food distributor, is entering dates in the department calendar. The court demand in front of her lists a date for handing over documents, and she assumes any pushback can wait until then.

That assumption can be wrong. According to the subpoena-triage skill in Anthropic's claude-for-legal repository (litigation-legal plugin), deadlines for objecting to a subpoena often run from the earlier of the compliance date or a fixed number of days after service. The period counted from service may therefore end before the compliance date does.

The word "often" matters, because the rule depends on the forum and the subpoena type. The skill tells Claude to research the applicable rule first (FRCP 45 for federal, the state equivalent otherwise) and verify that it is current. Nadia notes the date served, and an attorney confirms the deadline in the draft calendar.